Because websites go stale, an owner reviewing Claude's summary of their site may well spot something wrong, and fixing it takes only seconds. That quick catch is the reason the draft is shown to the owner instead of being saved silently. Claude is therefore told to regard a correction as an expected part of onboarding and not as a failure, according to the website-research guidance in smb-onboard, the onboarding skill of Anthropic's Small Business plugin.